A bootcamp instructor, Carmen, wants students to see exactly which external tools their Claude Agent SDK agents picked up. Half the class uses TypeScript and half uses Python, and so far they have been scrolling through raw message dumps.

A short filter on the init message prints only the MCP (Model Context Protocol) tools, whose names start with `mcp__`. It goes inside the loop over `query()`. In TypeScript:

```typescript
if (message.type === "system" && message.subtype === "init") {
  const mcpTools = message.tools.filter((name) => name.startsWith("mcp__"));
  console.log("Available MCP tools:", mcpTools);
}
```

In Python, with `SystemMessage` imported from `claude_agent_sdk`:

```python
if isinstance(message, SystemMessage) and message.subtype == "init":
    mcp_tools = [t for t in message.data.get("tools", []) if t.startswith("mcp__")]
    print("Available MCP tools:", mcp_tools)
```

TypeScript reads `message.tools`, while Python reads the list from `message.data`. The output covers servers already connected or with a cached tool list, and other servers' tools are absent.